Reported workplace AI use among U.S. employees rose from 20 percent in 2023 to 40 percent, meaning two in five workers said they used AI at work where one in five had said so before. That finding comes from the September 2025 edition of the Anthropic Economic Index, which Anthropic cited in its April 30, 2026 article "Building AI agents for the enterprise."